**Q: I maintain a multi-cloud wrapper for Claude. Is there one model where mid-conversation effort changes are supported everywhere?**

Claude Opus 5.5 is the only one. Per-message effort, the beta Messages API feature that changes the level with a `role: "system"` message and `output_config.effort`, supports it on every platform offering the feature: the Claude API, Claude Models on Google Cloud (Anthropic managed and Google managed), Microsoft Foundry (hosted on Anthropic and hosted on Azure), Amazon Bedrock, Amazon Bedrock (`bedrock-runtime`) and Claude Platform on AWS. Claude Fable 5.1 comes close but is missing from Microsoft Foundry (hosted on Azure). Your wrapper still needs one special case: on `bedrock-runtime`, send `mid-conversation-output-config-2026-07-01` in the request body's `anthropic_beta` array instead of as a header. Managed Agents does not offer per-message effort.